A graduate student in chemistry, Hana, asks Claude about lab safety and receives an answer containing detail that she believes could seriously help someone make a dangerous substance. She didn't trick the model or use any special prompt, so she is unsure whether it counts as something to report.

It does. Anthropic treats content that could meaningfully assist cyber, biological or chemical threats as a harmful output, and harmful outputs are one of the model safety issues it asks people to report, alongside jailbreaks and prompt injections. The channel is the Model Safety Disclosure Program on HackerOne. Hana's next step is to read that program's policy, which sets out the scope, the reporting guidelines and what to include, and then file her report there. No monetary reward is offered, because it is a disclosure program and not a bug bounty.